To give an organization member the `user` role from a terminal, store the member's User ID in `USER_ID` and an API key in `ANTHROPIC_API_KEY`, then send `{"role": "user"}` as the JSON body:

```bash
curl https://api.anthropic.com/v1/organizations/users/$USER_ID -H 'Content-Type: application/json' -H 'anthropic-version: 2026-10-21' -H "Authorization: Bearer $ANTHROPIC_API_KEY" -d '{"role": "user"}'
```

Console and API organizations accept `user`, and so do Claude Enterprise organizations. This command calls `POST /v1/organizations/users/{user_id}`, the Claude API endpoint named Update User.